An operations technician at a marina plans to bring live dock cameras into Claude and group the footage, and he wants to confirm that the connector has named tools for that before he starts. The VideoDB connector, which connects RTSP feeds for continuous analysis, indexing and webhook alerts, lists these tools among its set:

```
connect_rtstream
create_rtstream_index
create_rtstream_alert
create_event
export_rtstream_recording
```

It also lists tools for collections and indexes:

```
create_collection
create_index
aggregate_index
```

The technician can check these eight names on the VideoDB listing in the Claude marketplace against his plan for live feeds and organized libraries.